**One of my custom Skills vanished from the list and fetching it gives a 400. I only dropped the Skills beta header. Is it gone?**

Check whether all of its versions were deleted while you were using the `skills-2025-10-02` beta. The beta let you delete a Skill's only version, leaving a Skill with none. Without the header, the Claude Skills API has no current version to return for such a Skill. As a result, `GET /v1/skills/{skill_id}` responds with a 400 error, and list responses leave the Skill out.

The Skill still exists, and you have two options. Upload a version to it, which ends both the 400 error and the omission from lists. Or delete it, which remains allowed even though it has no versions.